Before recommending a coding agent add-on to a client who runs on Fastly, a consultant wants an itemized list of what it contains, so she can compare it with the tools the client already uses.

The Fastly Agent Toolkit, a plugin made by Fastly and listed in the Claude plugin marketplace, contains six skills:

1. Fastly platform knowledge: services, caching, WAF, TLS, DDoS, purging and API usage.
2. Fastly CLI operations.
3. Falco: VCL linting, testing, simulation and formatting.
4. Viceroy: local WASM-based Compute execution and testing for Rust projects.
5. Fastlike: Go-based local Compute execution.
6. XVCL: a VCL transpiler with metaprogramming features.

Because the skills are installed one by one, she can recommend only those that match the client's workflow.